**Q: I don't want Claude Code tied to my Claude subscription. I'd like it billed as API usage. Can I choose that when signing in from the terminal, and how do I sign out later?**

Run `claude auth login` with the `--console` flag. That signs you in with Anthropic Console for API usage billing instead of a Claude subscription:

```bash
claude auth login --console
```

The login command has two other flags. `--email` pre-fills your email address, and `--sso` forces SSO (single sign-on) authentication. One exception applies: if managed settings require a Claude apps gateway sign-in, you run the command with no flags in a terminal, on Claude Code v2.1.316 or later.

To log out of your Anthropic account, use:

```bash
claude auth logout
```